An insurer's regional sales manager needs the approved company wording for a broker presentation, and everything at the firm lives in Microsoft 365. The search strategies in Tribe AI's Brand Voice plugin for Claude Cowork, used by its discover-brand skill, say to check marketing or communications SharePoint sites first, as they are the most common location for brand docs. Enterprise organizations often centralize brand documentation on SharePoint sites. Within those sites, the document libraries are searched for PDF brand guides and PowerPoint brand decks, with the queries "brand guide" (Word, PDF, PowerPoint), "brand book" and "editorial guidelines". SharePoint metadata offers one more route, since it can be used to look for brand-tagged content.